**`wait` tool: parameter, header, or tool entry?**

*Async tools, Messages API. Where does wait go? Exact shape, please.*

It is an entry in the `tools` array, with the type `wait_20261101`, the name `wait`, and a `max_wait_seconds` value. In Python:

```python
MAX_WAIT_SECONDS = 600

tools = [
    {
        "name": "list_packages",
        "description": "List the packages in the repository.",
        "input_schema": {"type": "object", "properties": {}},
    },
    {"type": "wait_20261101", "name": "wait", "max_wait_seconds": MAX_WAIT_SECONDS},
]
```

Anthropic's async tool loop tutorial places the wait tool last in the list and sets `max_wait_seconds` to 600. Declaring it is half of the work, since your own loop has to answer the wait calls that Claude makes to this tool. The SDK's tool runner can't do that, because it doesn't support async tools. Use a model that supports async tools.